Counsel working inside a company need a profile built around risk calibration, outside firms and board reporting, while fee structure, retainer and contingency belong to solo practice and are dropped or marked N/A. Their profile therefore carries four parts: Company profile, Risk calibration (including ASC 450 accounting-standard, reserve and board-memo rows), Outside counsel bench, and Board/audit committee memo. This is the structure that the `cold-start-interview` skill of the litigation-legal plugin, published in anthropics/claude-for-legal, writes when the selected role is `in-house`.